**Q: Did I hear right that the MaestrIA builder says to write your evaluation before your features?**

You did. Benjamin Torralbo's advice to other builders was "Eval first, features later." For MaestrIA, his home repair diagnosis app that won the "Keep Thinking" Prize at the Built with Opus 4.7 Claude Code hackathon, he said the single most important thing he did was build an auditable 9-dimension eval. It ran against 12 real cases, with ground truth recorded by his father, a carpenter. "That eval, not my intuition, told me what was working and what wasn't," he said. He added that if he did another hackathon, the eval would be the first commit.